**Worked example: testing an embedded site in a new build of a listed connector**

Priya maintains a connector with a Community listing in Claude's Connectors Directory, at `https://mcp.example.com/mcp`. Her new build adds an embedded site, a website that her MCP App loads in an `<iframe>` inside its view. Claude blocks embedded-site origins under a Community listing, so she wants to test the build as a custom connector, one added by URL whose address matches no listing.

**Attempt 1.** She adds `https://mcp.example.com/mcp?build=next`. Claude doesn't use the query string when it matches an address to a listing, so the address matches hers. Claude treats the connector as the directory connector and blocks the site. The build needs its own address.

**Attempt 2.** She runs the build as a local server. Claude blocks origins for local servers too.

**Attempt 3.** She keeps the server on her machine but exposes it through a tunnel URL, which makes it a custom connector. Her path is `/Next/mcp`. The capital letter stops the connector from counting as custom, as `%`, `;`, or `//` would, and the origins stay blocked.

**Attempt 4.** She changes the path to `/next/mcp`. Claude asks her to allow the declared origins, she agrees, and the site loads.

**What the result shows.** Embedded sites for custom connectors are available to Priya's organization. It tells her nothing about what people in other organizations see. It also doesn't carry over to her listing: once the build is served at the listed URL, Claude treats it as the directory connector again, and the site that loaded in testing is blocked under the Community listing.